The customer-research skill belongs to the customer-support plugin in Anthropic's knowledge-work-plugins repository on GitHub. It carries out multi-source research on a customer question, a product topic or an account-related inquiry. Findings from all available sources are then synthesized into one result, with clear attribution showing where each finding came from and confidence scoring showing how far the answer can be trusted. The plugin that contains it is designed primarily for Cowork, Anthropic's agentic desktop application, and it also works in Claude Code.